`client.beta.memory_stores.memory_versions.list` in the Python SDK, given a store ID and a `memory_id`, walks the version history of a single memory. It belongs to Claude Managed Agents memory stores (public beta), where a memory is one persistent text file and each version is an immutable snapshot of a change to it. Iterate over the result and read fields such as `v.id` and `v.operation`:

```python
for v in client.beta.memory_stores.memory_versions.list(store.id, memory_id=mem.id):
    print(f"{v.id}: {v.operation}")
```